An operations lead is writing a how-to note for new hires on a deal team. Sometimes a deal arrives as a file, and sometimes an analyst has only what was said on a phone call. She needs to know whether the screening tool demands a document.

The `screen-deal` slash command, from the private-equity plugin in Anthropic's financial-services repository (anthropics/financial-services), treats the file as optional. Its header shows the argument hint:

```
---
description: Screen an inbound deal (CIM or teaser)
argument-hint: "[path to CIM/teaser file]"
---
```

The argument is the path to a CIM or teaser file, the document describing the deal. When a path is provided, the command tells Claude to use that file. Without one, Claude is instructed to ask the user for the deal materials or a description. Her note can say that an analyst with no file may run the command and describe the deal.